Working from memory, a developer of a game's dialogue engine drafts a plan to speed up its Claude API calls. The plan lists parameter names, limits and prices that she read some time ago.

Those details should be checked against the live documentation before anyone relies on them. That applies to each latency lever's availability, parameters, limits and price, and current pricing should be fetched before any dollar figure is stated.

The `/claude-api latency-optimize` workflow fetches the pages it needs in one batch and says so if a fetch fails. Where it has a bundled reference for that lever, it uses it and labels the facts "cached, not verified". Otherwise it states no figures and sizes the change as largest, medium or small. A bare list of options states no availability, parameters, limits or prices, so it needs no fetch.